**payroll-prep: no invented burden rate**

The payroll-prep skill in Anthropic's Small Business plugin tells Claude not to allocate labor to jobs with an invented or standard burden rate, the loading applied on top of raw wages. Every job margin in the business inherits that number, so a guessed 22% loading makes them all wrong in the same direction, which the skill calls the hardest kind of error to notice. Claude is instead told to allocate raw wages, label them as raw, ask the owner for their burden rate once, and remember it.